**Am I right that the initiating-coverage skill uses EV/EBITDA for mature companies and a revenue multiple for fast growers?**

Yes. In the anthropics/financial-services repository, the Task 3 valuation workflow of the initiating-coverage skill includes a comparables check that the chosen multiple is appropriate, and it pairs the two cases as "EV/EBITDA for mature, EV/Revenue for high-growth". EV is enterprise value, and EBITDA is earnings before interest, taxes, depreciation and amortization. The workflow's illustrative example follows the mature-company route: it applies a peer median EV/EBITDA of 13.8x to a target's EBITDA of $550M for an implied enterprise value of $7,590M. For a high-growth company, enterprise value over revenue is the multiple the check treats as appropriate.